**Adding a plugin to a Bundle returns `cmek_operation_unsupported`. Did I format the request badly?**

The cause is your organization's setup. CMEK stands for customer-managed encryption keys, and this `400` code from the Claude Tag API (beta, Claude Enterprise only) means that your organization uses them. Through the API, such an organization can't add repositories or plugins, and it can't add or update credentials or domain entries.

You'll see one of two messages, with braces marking the parts that vary:

```text
{field}: entries cannot be added through this API for an organization that uses customer-managed encryption keys
```

```text
this API stores no {credential or domain} for an organization that uses customer-managed encryption keys
```

Ask your Anthropic account team what your organization is able to change.